**Q: Coming from orchestration tools where I write the job graph and submit it. Where do I upload my workflow definition in Claude Managed Agents?**

With dynamic workflows there is nothing to upload or submit. In Claude Managed Agents (beta), the agent is the author of the workflow, and the agent also decides whether a task needs a run at all. No API call starts one.

Your part is to describe the work in a `user.message`, for example "Compare these 200 vendor proposals and rank them." An agent whose `multiagent` block has type `multiagent_20261001` with `workflows` enabled reads that message, then either handles it directly or writes a workflow and starts a run. You steer that decision through a `system` prompt line that says which tasks call for a run, and a user can ask for one in the message itself.